**Keeping chat, code, and commands in one window**

Santiago works on a laptop on the train. He flips between Claude, a separate terminal window for running tests, and an editor for reading files, and on a small screen he keeps losing his place.

Claude Code Desktop, the Code tab of the Claude desktop app, lets him arrange one workspace instead. The chat, diff, terminal, file, and browser panes can be dragged into whatever layout he wants, so the chat can sit next to the diff of Claude's changes. This shortcut opens the terminal, where he runs commands alongside his session:

```
Ctrl+`
```

When he wants to read a file, clicking its file path opens it. The app is available for macOS, Windows, and Linux (beta), and the Code tab requires a Pro, Max, Ultra, Team, or Enterprise subscription.